An administrative key from last spring already powers several scripts at a crossword-puzzle publisher. This week the organization admin switched on event recording in Claude Console, and a developer assumed that the old key would now read those events as well. It does not.

The events belong to the Activity Feed, the Compliance API's record of who did what and when. A Console Admin API key can read that feed through the `read:compliance_activities` scope, but the key carries this scope only if it was created while the Compliance API was enabled for the organization. The spring key was created while the Compliance API was off, so it lacks the scope.

The remedy has two steps. Confirm that the Compliance API is enabled, then have an organization admin create a new Console Admin API key in Claude Console and give that key to the feed reader.